**Q: Claude Science setup shows two settings that both sound like internet access. I turned on the web requests one. Surely that's enough?**

For reaching websites, Claude needs both, and they do different jobs.

* **Allow plugin-listed web requests** lets Claude look things up on the websites that the Claude Science plugins list. The plugins are limited without it.
* **Use the internet while making files** lets Claude install packages. Claude also needs this setting to reach the websites that the plugins list.

With only the first one on, you are missing the setting that covers package installation and that Claude depends on to get to the plugin-listed sites. Turn on **Use the internet while making files** as well.